**Q: Where do Claude's cloud sessions run on Enterprise, and do connector credentials sit in there too?**

In the new Claude experience on Enterprise, Anthropic says each cloud session runs in its own isolated virtual machine. Connector credentials, which give Claude access to the tools an organization connects, are kept outside that virtual machine. Anthropic listed this design among its protections for sensitive business data in the article "More ways to work with Claude: Sheets, Whiteboards, and Interactive Connectors," next to encryption of Enterprise organizations' data in transit and at rest.